**Immediate children or the full subtree of a memory directory**

A listing of a Claude Managed Agents memory store (beta, persistent path-addressed documents) can reach one of two levels beneath the directory chosen with `path_prefix`. Everything nested below it is what you get by default or with the value `0`. Just the entries directly inside it come back with the value `1`. No in-between setting exists, so asking for `2` produces a `400` error, as does every other unsupported value. The list parameter that makes this choice is `depth`.